Async code that read a raw response with a bare `response.parse()` in 0.x of the Anthropic Python SDK must add `await` in v1. The same holds for `read()`, `text()` and `json()`, while headers and other metadata are read without awaiting, and sync-client `parse()` calls stay as they are. The reason is the new return type of the async client's `.with_raw_response`, whose reading methods are coroutines: `AsyncAPIResponse`.

```python
# Before (0.x)
response = await client.messages.with_raw_response.create(...)
message = response.parse()

# After (v1)
response = await client.messages.with_raw_response.create(...)
print(response.headers["request-id"])  # still plain attribute access
message = await response.parse()
```